Claude Code v2.1.154 through v2.1.282 show "Remote Control requires feature-flag evaluation" whenever `DISABLE_TELEMETRY` or `DO_NOT_TRACK` is set. One of the two environment variables is enough to block Remote Control, the feature that connects claude.ai/code or the Claude mobile app to a local session. The fix on these versions is to update Claude Code to a release that supports Remote Control with these variables set. In an organization that requires Trusted Devices, the variable must still be unset.